**I assumed "Core meeting controls" in the Zoom plugin's Electron Meeting SDK module map was only audio, video and screen share. Is that all of it?**

No, those are only half of the group. In the partner-built Zoom plugin for Claude (repository anthropics/knowledge-work-plugins), the module map groups the Zoom Electron SDK module reference files, and "Core meeting controls" holds six modules. The three you named match `zoom_meeting_audio`, `zoom_meeting_video` and `zoom_meeting_share`. The other three are `zoom_meeting_participants_ctrl`, `zoom_meeting_chat` and `zoom_meeting_recording`.

As file names, the full group reads:

- `module-zoom_meeting_audio.md`
- `module-zoom_meeting_video.md`
- `module-zoom_meeting_share.md`
- `module-zoom_meeting_participants_ctrl.md`
- `module-zoom_meeting_chat.md`
- `module-zoom_meeting_recording.md`